The operations lead at a comic-book publisher is drawing a decision chart for audits of Claude's connection to the artwork server. Her draft has parallel branches, so one audit could trigger several fixes at once. The chart should be a sequence instead.

In the final step of the Claude Enterprise MCP tunnel check, the Owner compares **Certificates** with the engineer's list, checks each token, and follows only the first case that applies, if any:

1. **A certificate or token is unknown**, meaning no cluster or host uses it and no Owner recognizes it. Revoke it, unless the exception for an unrecorded certificate authority (CA) forbids revoking certificates, and respond to a compromised tunnel either way.
2. **Your CA was revoked.** Have new connect tokens deployed first if one leaked, then ask the engineer to follow "If the CA was revoked."

When both are true, the first branch wins.